# How to alert on failing polls in a Claude Code self-hosted environment

In a Claude Code self-hosted environment (public beta on Team and Enterprise plans), the runner executes cloud sessions on your hosts, and the optional orchestrator starts runners as sessions queue. Both poll, and both keep answering `200` on `/healthz` while alive, so poll failures need their own alerts.

1. **Scrape the runners.** Each runner exposes Prometheus metrics at `GET /metrics`, using the same port as its `/healthz` endpoint.

2. **Alert on poll age.** The runner's `/healthz` body has `last_poll_age_ms`, the time elapsed since the last successful poll. It grows while Anthropic is unreachable, which makes it suitable for an alert and unsuitable for a liveness probe. Leave liveness on the HTTP status code.

3. **Cover the runner that never polls successfully.** Until a first poll succeeds, `last_poll_age_ms` and `last_poll_at` are `null`. Add a second alert on the counter `claude_code_self_hosted_runner_poll_errors_total`, whose series are present from process start:

   ```
   rate(claude_code_self_hosted_runner_poll_errors_total[5m]) > 0
   ```

4. **Watch the orchestrator's `connected` field.** The orchestrator serves `/healthz` on its own health port. In the body, `connected` says whether the most recent poll succeeded, and it is the field on which to gate alerting and readiness.

5. **Read the neighboring fields when the orchestrator alert fires.** `last_error` gives the reason when `connected` is `false`, and `queue_counts` lists spawn request counts by state.